Someone using a screen reader with Claude Code gets suitable output through `axScreenReader`, a key that project and local settings files cannot hold, since it is limited to user or managed settings. An organization that wants its announcements to appear at startup uses `companyAnnouncements`. Anyone who would rather not see a session recap on returning to the terminal turns it off with `awaySummaryEnabled`. All four settings files accept the announcements key and the recap key.